A build engineer has an instrumented test script, and she wants its timings to appear inside the trace of the Claude Code session that ran it. Her current workaround is writing a run ID to a temporary file.

With beta tracing active, Claude Code sets the `TRACEPARENT` environment variable, which holds W3C trace context, for local commands. These include Bash, PowerShell, hook, and status line commands. For a Bash or PowerShell command that Claude runs, the value is the context of the `claude_code.tool.execution` span, the record of that tool's execution. Her script can read it:

```bash
echo "$TRACEPARENT"
```

By default, Claude Code sets the variable only when `ANTHROPIC_BASE_URL` is unset or points at the Anthropic API. Behind a proxy that accepts unrecognized headers, `CLAUDE_CODE_PROPAGATE_TRACEPARENT=1` turns it on.